**How many discovery documents does a Claude connector need?**

Two documents have to be available, each answering with status `200` and valid JSON, for OAuth discovery on an MCP (Model Context Protocol) server used as a Claude connector. One is the protected resource metadata at `/.well-known/oauth-protected-resource`, which is always checked. The other describes the authorization server and can be at either `/.well-known/oauth-authorization-server` or `/.well-known/openid-configuration`; you need just one of that pair. Verifying these responses is the discovery metadata step of the connector diagnostic checklist.